**When exactly is turning thinking off not allowed on Claude Opus 5? I'd like to catch bad combinations before sending.**

There are two cases to check. On Claude Opus 5, `thinking: {"type": "disabled"}` returns a 400 error when effort (`output_config.effort`, the control for token spending) is `xhigh` or `max`. It also returns a 400 error when combined with a per-message effort change, which is how you switch levels mid-conversation.

The fix is the same for both: omit the `thinking` field (`Thinking` in the C# and Go SDKs) or ask for adaptive thinking. These request fields avoid the error at `xhigh`:

```json
{
  "model": "claude-opus-5",
  "thinking": {"type": "adaptive"},
  "output_config": {"effort": "xhigh"}
}
```